**A plan kept in thinking may never be reviewed**

If an executor model works out its approach solely inside thinking blocks, the stronger model it consults might never see that approach, so an application should not count on it. What the consulted model does read is the system prompt, the tool definitions, previous turns with their tool results, and the executor's text up to that point in the turn. These are the contents of the transcript passed to the advisor model in the Claude API's advisor tool, which is in beta.